# Worked example: one contrast failure in an accessibility-review report

The accessibility-review skill in Anthropic's Design plugin writes its WCAG 2.1 AA accessibility audit as a Markdown report. Suppose a page has normal-size body text whose contrast ratio against its background measures 3.5:1. That hypothetical value can be followed through the template.

The skill advises starting with contrast and keyboard checks, since they catch the most common and impactful issues. Its quick reference gives criterion 1.4.3 as at least 4.5:1 for normal text and 3:1 for large text, so 3.5:1 fails for this body text, although it would pass for large text. The result goes in the color contrast table:

```markdown
| Element | Foreground | Background | Ratio | Required | Pass? |
|---|---|---|---|---|---|
| Body text | [color] | [color] | 3.5:1 | 4.5:1 | ❌ |
```

The failure also becomes a row in the Perceivable findings table, with its criterion, severity and recommendation. Perceivable additionally covers 1.1.1 (alt text for non-text content), 1.3.1 (info and structure conveyed semantically) and 1.4.11 (non-text contrast of at least 3:1 for UI components and graphics). Operable, Understandable and Robust have matching tables, and the summary at the top counts issues as Critical, Major or Minor.

Two more tables appear in the template. The keyboard navigation table records each element's tab order and its Enter/Space, Escape and arrow key behavior. The screen reader table shows how each element is announced and any issue with it.

A ranked list of priority fixes, from critical to minor, ends the report. The skill says to prioritize by impact, fixing what blocks users first and polishing later.